**N26 and Claude: why a digital bank chose an AI system for document work**

N26 is a fully licensed bank that offers a 100% digital banking experience. It serves digital-native customers across 24 European markets, and Anthropic has published a customer story about how it uses Claude, Anthropic's AI assistant.

The story begins with a problem of scale. N26's customer base was growing rapidly across European markets, yet many essential processes were still manual, document-heavy and time-consuming. Staff were spending more and more of their time on four kinds of work: classifying documents, extracting information, translating, and drafting materials based on complex multilingual sources. The rising volume of customer interactions produced bottlenecks that affected both customer experience and internal efficiency.

Two sets of considerations shaped the bank's choice. The first concerned capability: N26 selected Claude for its advanced reasoning and its multimodal capabilities, which, by Anthropic's account, proved essential for the sophisticated decision-making that financial processes require. The second concerned the way Claude is delivered. Because Claude was available through AWS Bedrock in Europe, N26 obtained the regulatory compliance, security and scalability that it required as a fully licensed bank.

One deployment shows how the choice relates to the original problem. A bank that operates digitally still receives physical claim letters. At N26, Claude processes these incoming letters, classifies the documents and initiates the appropriate actions within the relevant teams. Document classification was one of the tasks that had been consuming a growing share of staff time. The customer story does not name the Claude model version used for this work.